# Alpha helper functions in the TypeScript Agent SDK

Besides `query()`, which runs an agent, the TypeScript Agent SDK (`@anthropic-ai/claude-agent-sdk`) has several alpha functions for inspecting configuration and working with local session data.

**Settings.** `resolveSettings()` merges Claude Code settings for a directory without spawning the CLI, and its API may change before stabilization. It returns a `ResolvedSettings` object with three properties:

| Property | Contents |
| :- | :- |
| `effective` | The merged `Settings`, after every enabled source is applied in precedence order |
| `provenance` | The source that supplied each top-level key in `effective` |
| `sources` | Raw settings per source as `{ source, settings, path?, policyOrigin? }`, lowest precedence first |

**Model blocking.** `matchDeniedModels(models, deniedModels)` needs Agent SDK v0.3.323 or later and resolves to `{ denied: boolean[]; warnings: string[] }`. Each model gets one Boolean, `true` when an entry in the `deniedModels` list blocks it. The warnings flag ignored input and entries that block more or less than they appear to. A `false` is no proof that the model is allowed, because Claude Code also checks aliases and model overrides.

**Forks, Remote Control and usage.** Four more functions require v0.3.354 or later:

* `copyTranscriptForFork()` copies a session's transcript for a fork into a writable stream that your application supplies. It replaces `forkSession()` when each message's UUID has to be kept.
* `copySubagentsForFork()` copies subagent transcripts from a session to its fork.
* `loadRemoteControlHost()` returns functions for serving local folders over Remote Control from your application.
* `readUsageStats()` counts sessions, messages and tokens in local transcripts, using the same method as the `/stats` command.